Keeping the overdue and due-soon bands limited to real compliance deadlines requires moving pre-rule items somewhere else. In the Regulatory Counsel plugin from Anthropic's claude-for-legal repository, an ANPR, NPRM or RFI is tracked as a `watch` entry (a forward-looking item with no obligation today) or a `comment-decision` entry (the team is deciding whether to file a comment). Neither kind counts as a compliance gap. The gap-surfacer skill's status report therefore gathers both under their own heading, "👀 Watch items (forward-looking — pre-rule)".